**Query routing with LlamaIndex and Claude**

A router receives a user's question and picks which of several query engines should answer it. In the Python library LlamaIndex, `RouterQueryEngine` does this job, and the Claude Cookbook notebook "RouterQuery engine" (published March 1, 2024) demonstrates it with Claude as the language model. The candidates that the router chooses among are called query engine tools. They can be different indices or query engines over the same documents, or engines over different documents, which suits the pattern to multi-document search.

Three layers make up the notebook's design. At the bottom are two indices built from one set of documents: a `SummaryIndex` for summarization questions and a `VectorStoreIndex` for questions about specific context. In the middle, each index's query engine is wrapped by `QueryEngineTool.from_defaults`, together with a `description` that says what the tool is useful for. At the top sits the router, which takes a selector and the list of tools.

```python
from llama_index.core import SimpleDirectoryReader, SummaryIndex, VectorStoreIndex
from llama_index.core.tools.query_engine import QueryEngineTool
from llama_index.core.query_engine.router_query_engine import RouterQueryEngine
from llama_index.core.selectors.llm_selectors import LLMSingleSelector

documents = SimpleDirectoryReader("data/paul_graham").load_data()
summary_index = SummaryIndex.from_documents(documents)
vector_index = VectorStoreIndex.from_documents(documents)

summary_tool = QueryEngineTool.from_defaults(
    query_engine=summary_index.as_query_engine(
        response_mode="tree_summarize",
        use_async=True,
    ),
    description="Useful for summarization questions related to Paul Graham essay on What I Worked On.",
)
vector_tool = QueryEngineTool.from_defaults(
    query_engine=vector_index.as_query_engine(),
    description="Useful for retrieving specific context from Paul Graham essay on What I Worked On.",
)

query_engine = RouterQueryEngine(
    selector=LLMSingleSelector.from_defaults(),
    query_engine_tools=[summary_tool, vector_tool],
)
```

The selector in this design is `LLMSingleSelector.from_defaults()`. The descriptions feed into its choice: when the notebook asked for a summary of the document, the logged reasoning pointed out that one option specifically mentioned being useful for summarization questions about the essay, and the router selected that tool.